The Resend connector, an MCP server listed in the Claude marketplace, manages audience segments and subscription topics on the Resend email platform. Its listing gives four operations for segments: create, list, get and remove. For topics it gives five: create, list, get, update and remove. The connector's tools include `create-segment` and `create-topic`.